**The preserved-thinking model condition looks back to the block's creation**

The preserved-thinking model condition in Claude API compaction (beta header `compact-2026-09-04`) covers every compaction request made since a thinking block was produced, not just the latest one. A turn whose thinking passes through two compactions needs both to have run on a model with preserved thinking. Compactions that happened before the thinking existed don't count against it. One way to meet the condition is to send each compaction request to the model the conversation uses, for instance `claude-mythos-5-1` for a `claude-mythos-5-1` conversation.